Showing a styled card in the browser takes a workaround in the Chat SDK × Claude Managed Agents quickstart. A single Chat SDK card post gets two renderings. On Slack its JSX becomes Block Kit and on Teams it becomes an Adaptive Card, both natively. The Chat SDK web adapter lacks a card renderer in v1, so only the card's text fallback reaches the page. The quickstart writes that fallback as JSON inside a fence tagged ` ```card `, has `web/app.tsx` render the fence as a card, and supplies it as the card's `fallbackText`.